A crop-spraying drone company writes its ground-station software in Rust and wants Claude to look up field boundaries and wind readings through tools. The lead engineer has seen Python samples in which a helper carries out every tool call automatically and goes looking for the Rust version.

That helper is the tool runner, a beta SDK feature, and the Rust SDK doesn't have one. It is offered in the Python, TypeScript, C#, Go, Java, PHP and Ruby SDKs. A Rust application uses the manual loop, which means its own code takes on the jobs the runner would otherwise do: noticing when Claude requests a tool, running that tool, sending the result back, and keeping track of the conversation between requests. The team should plan for writing that loop as part of the ground-station work.